Saving generated text to disk calls for a tool with two required strings, a path and the file's full contents. In a streamed Claude API request, the contents can be delivered as they are generated, without the API's validation guarantee, by adding one flag. That flag does not go among the schema's `properties`. It is placed next to `name` and `description`, and it is called `eager_input_streaming`:

```json
{"name": "write_file", "description": "Write text to a file", "eager_input_streaming": true, "input_schema": {"type": "object", "properties": {"path": {"type": "string"}, "contents": {"type": "string", "description": "Full file contents"}}, "required": ["path", "contents"]}}
```